A food-truck finder shows gray placeholder shapes while its login panel loads. When the real AI sign-in control appears, the panel jumps, because the developer guessed the placeholder's height and corner rounding.

The real dimensions are defined. The control is the Claude button in Claude Platform OAuth, a prerelease Beta Service that can change. At its default font size of 14 pixels, on a page whose root font size is 16 pixels, the button is 40 pixels tall with an 8-pixel corner radius. Its padding is 8 pixels above and below and 12 pixels at the sides. The CSS expresses them this way:

```css
min-height: calc(40em / 14);
padding: calc(8em / 14) calc(12em / 14);
border-radius: calc(8em / 14);
```

A placeholder 40 pixels high with 8-pixel corners matches those conditions. All three values scale with the button's font size, so a resized button needs a resized placeholder.